# Worked example: two developers enable Bash sandboxing in Claude Code

Priya works on macOS and Tomás works on Windows. Both want Bash sandboxing, the Claude Code feature that limits where Claude's shell commands can write and which hosts they can connect to.

**Priya on macOS.** She has nothing to install, since Bash sandboxing runs on macOS as it is. She types `/sandbox` in Claude Code and goes straight to choosing a mode.

**Tomás on Windows.** His route is longer. To use Bash sandboxing on Windows, he runs Claude Code in WSL2, where it needs the same packages as Linux: bubblewrap and socat. He types `/sandbox` before installing them, and the panel shows only a **Dependencies** tab, which is what appears when a required program is missing. The tab lists each program and marks the absent ones. His WSL2 environment runs Ubuntu, so he installs both packages and then restarts Claude Code:

```bash
sudo apt-get install bubblewrap socat
```

Had the tab reported Ubuntu's AppArmor restriction, he would have needed to fix that too.

**Choosing a mode.** Tomás asks which of the two sandbox modes is stricter. Priya explains that neither is. Regular permissions and auto-allow apply the same limits, and the mode sets how often Claude Code asks for approval of sandboxed commands. Both developers want to keep reviewing what Claude runs, so they pick **Sandbox commands, with regular permissions**, the default. In that mode, Claude Code asks for approval as their permission rules and permission mode say.